**Roster or dynamic workflows? Both look like "more agents" to me in Claude Managed Agents, and I can't tell which one my job needs.**

Look at the shape of the work. A roster (`subagents.predefined_agents`) fits when your agent should hand well-scoped tasks to cheaper workers, or to specialists that bring their own system prompts and tools. Dynamic workflows (`"workflows": {"type": "enabled"}`) fit work made of many pieces, work that can proceed in parallel, or a long task that should finish sooner. There the agent writes a program that the server carries out in the background, running many agents in phases.

Passing a database question to a SQL specialist is roster work, whereas applying one step across hundreds of records is workflow work. An agent can have both in its `multiagent_20261001` block, which is in beta and not offered on Amazon Bedrock.